Tool search, the Claude Platform feature that loads tool definitions on demand instead of upfront, suits agents with many tools. The guideline is 10 or more tools, most of which go unused on a given turn. It is also worth adding when baseline context usage, meaning the context taken up from the start, becomes noticeable.